**Q: We removed a Slack workspace from Claude Tag, set it up again, and now the ID we had saved returns 404. What happened, and how do we find it?**

The saved ID belonged to the earlier setup. A Claude Tag Slack workspace's `id` starts with `slws_` and stays the same only for as long as the workspace is set up. Removing the workspace and setting it up again gives it a new `id`, and the old one keeps returning 404. To find the new one, look the workspace up by its Slack identifier. The Anthropic Terraform provider (public beta) lets you do this:

```hcl
data "anthropic_beta_claude_tag_slack_workspaces" "lookup" {
  slack_workspace_id = "T0123ABCD"
}
```

The returned item's `id` is the current identifier.